**Q: I wrote a little helper that lowercases the store name and swaps in hyphens to build the memory directory path. Good enough?**

Drop the helper and read the value the API returns. When a memory store (beta) is attached to a Claude Managed Agents session and mounted in its sandbox, the session's memory-store resource includes a `mount_path` field with the exact location. Java and PHP call it `mountPath`, while C# and Go call it `MountPath`. Your helper imitates the naming rule, which places a slug of the display name under `/mnt/memory/`, but the returned field is what you should rely on. The right path matters because writes to other locations under `/mnt/memory/` fail.